Connections between engineers working on related ideas happened by accident at Jamf, Nick Benyo said in his Q&A with Anthropic. His team was exploring a remedy: a skill with a guided template for workshopping an idea and checking its feasibility, which saves the output to a persistence layer and runs similarity search to find colleagues doing related work. Jamf's earlier builds had mostly been read-heavy. The capability behind the new idea, and the one Benyo called most exciting, was shared read/write between users in Claude Cowork.